**Supplying environment variables to a plugin's MCP server in Claude Code**

An MCP server bundled in a Claude Code plugin may depend on environment variables, and the place to define them is the shell that launches Claude Code. Once they are defined there, open a new session. You know this is the problem when the `/plugin` panel's **Errors** tab reports `Invalid MCP server config for "<server>"` and the error after the server name reads `Missing environment variables: <names>`, with the absent variables named.